**Q: Our Azure Functions finish in seconds, so surely a two-hour cap on incoming Entra tokens is plenty for Claude API federation?**

How long your function runs doesn't matter here. Azure issues managed identity tokens with up to 24 hours between the `iat` (issued at) and `exp` (expiry) claims. It caches each resource's token for that window, and there is no way to force an early refresh. The Anthropic federation issuer therefore has to accept the full day:

```json
"max_jwt_lifetime_seconds": 86400
```

This has a security cost: the longer the accepted lifetime, the longer a leaked Microsoft Entra token can still be exchanged for an Anthropic access token. Should a token leak, disable the federation rule.